Testing against an MCP server on loopback requires an allowlist entry, because `127.0.0.0/8` is not among the RFC1918 ranges that an MCP tunnel proxy on Claude Platform (research preview) dials by default. Use that entry for local testing only, and keep the private ranges beside it, as a custom list replaces the default:

```yaml
upstream:
  allowed_ips:
    - 10.0.0.0/8
    - 172.16.0.0/12
    - 192.168.0.0/16
    - 127.0.0.0/8       # loopback, for local testing only
```

These CIDRs go under `upstream:`, then `allowed_ips:`, in `config/mcp-proxy.yaml`.